**How much history to scrub**

A fitness coaching app is dropping delayed tool results from a stored conversation. The developer deleted the pause-style tool from the tool list and now wonders which older mentions of it must go too.

The tool is the wait tool of async tools on the Claude Messages API, always named `wait`. Some error fixes ask for async calls to be turned into ordinary calls, each with one final result, and also for the wait tool to be removed from `tools`. In that case, every `tool_addition` or `tool_removal` block that refers to the wait tool has to be removed as well. These are the blocks that change tools mid-conversation. Earlier wait calls and their results can stay in `messages`, so those turns need no rewriting. Removing the wait tool invalidates the prompt cache from the start.